You set your Developer API key in the environment, then paste a cURL example from the Claude Platform docs. Look at its authentication line. If it reads `Authorization: Bearer $(ant auth print-credentials --access-token)`, the example uses CLI sign-in, not your key, so change that line to `Authorization: Bearer $ANTHROPIC_API_KEY`. If it sends `x-api-key`, it picks up `ANTHROPIC_API_KEY` already, as SDK and CLI examples do. Whatever the style, an organization-scoped key means the Claude API call must name a workspace as well, using `anthropic-workspace-id`.